Skipping a customer-managed key is allowed, since it is the single optional step, and skipping it avoids the loss of some features that attaching a key brings. It doesn't remove every lasting effect, though. Using customer-owned storage, like attaching the key, can permanently switch on a record of Anthropic personnel access to covered data. That record is Access Transparency, and both triggers arise when configuring Enterprise Frontier Safeguards (beta) on Claude Platform on AWS.